To see how engineers, product people, designers, and data teams at Anthropic really work with Claude Code, read the claude.com blog post titled "How Anthropic teams use Claude Code". Readers in three other fields have deep dives of their own:

- Legal: https://claude.com/blog/how-anthropic-uses-claude-legal
- Marketing: https://claude.com/blog/how-anthropic-uses-claude-marketing
- Cybersecurity: https://claude.com/blog/how-anthropic-uses-claude-cybersecurity

The main post is at https://claude.com/blog/how-anthropic-teams-use-claude-code.